**Q: Shift changes on our rotation are messy, and open items get lost. How does the handoff work in claude-tag-oncall?**

The `oncall-handoff` skill runs at rotation change in the team's monitoring channel, and it works from an incident channel too. Normally it is a scheduled routine, so the report is waiting when the shift turns over, but a person can also ask for it manually. Claude builds the summary and posts it directly as the report. The outgoing oncall then corrects it in place. After that, Claude walks the incoming oncall through the open items and notes when they take over. This skill is part of Anthropic's claude-tag-oncall plugin for @Claude in Slack.